What should a Python karaoke-lyrics parody app do when its first backup model errors out in the middle of a stream? Its developer sketched a loop to catch the failure and call the second backup by hand.

With `BetaRefusalFallbackMiddleware`, the beta client-side fallback middleware in the Claude Python SDK, streaming requests need no such loop. The middleware tries the fallback list in order after a refusal. A fallback request that fails is skipped, and the refusal's credit token moves to the next entry. If every entry fails, the app gets the refusal, so its handler should look for `stop_reason: "refusal"`.

Non-streaming calls follow other rules that vary by SDK. In Python, an error from a non-streaming retry is raised. An error on the very first request also comes back as usual, because the middleware retries only refusals.